**No waiting needed after pressing a button in a test**

Tomás came to Claude Code mods from browser automation. Out of habit he adds a pause after each simulated click in his tests and tries to locate buttons by their position on screen.

Neither habit is needed with the handle that `$.ui.mount` returns in a `claude plugin test` run. `$.ui.mount` draws through the mod's `ui.render` hook, and the handle's methods address elements by the `key` the mod gave them. Each method also resolves only after the mod's handler has finished, so an `await` is enough and the assertion can sit on the very next line.

```typescript
// ui is the handle returned by await $.ui.mount(...)
await ui.press({ key: 'more' })
expect(await ui.find({ type: 'Text', text: /^Count: \d+$/ })).toBeDefined()
```

Here `more` is the key the mod put on its counter `Button`. By the time `find` runs, the press handler has already completed.